File approval in Claude Desktop on 3P, version 19.56994.0 or later, is a one-time question in each direction for a managed MCP server. Claude asks the user once before it sends the first file to the server, and once before it saves the first file that the server offers for download. **Auto mode** and bypass permissions mode don't skip these questions. After the user approves, whether Claude asks before a call depends on the tool's policy and the permission mode.